**I'm new to async tools on the Claude API. If my app sends the result whenever it's ready, why is there a separate wait tool at all?**

Consider what Claude can do while your slow tool runs. Without the wait tool, it has two options: check on the work over and over, or end its turn with nothing to say. The wait tool adds a way to wait for the result.

```json
{ "type": "wait_20261101", "name": "wait", "max_wait_seconds": 600 }
```

Declaring it creates a duty for your application. With this entry in `tools`, Claude can call `wait` in any response, including one where no call is running, and your tool loop has to answer every wait call that it receives.